**Q: Users of my app paste stack traces into the middle of their sentences. With the TypeScript Agent SDK, can I flag those bits without pulling them out of the message?**

Use `inline_pastes` on the `SDKUserMessage`, which needs TypeScript Agent SDK v0.3.280 or later. It takes one string per paste and tells Claude Code which portions of `message.content` were pasted. Claude Code may then wrap each of them in `<pasted_content>` tags right where it sits, which lets Claude distinguish pasted material from the user's own words.

Two limits apply. Only the first 100 entries that aren't blank are used, and later ones are ignored. Also, if `message.content` contains several text blocks, a paste is wrapped only when it's in the last text block or makes up a whole block.